"Which work order do you mean?" a maintenance supervisor asks in a meeting. To him the phrase means a repair job on a machine, and to the production scheduler it means a batch of parts to build. He wants a combined dataset that does not blend the two.

The data-consolidate skill of the Claude for Manufacturing plugin keeps production work orders and maintenance work orders distinct, because the two systems use one word for different records. It builds the dataset around five anchor entities, the records that other data joins onto:

- part
- production work order
- sales order
- lot
- asset

The work order among those anchors is the production kind. The supervisor's repair jobs come from the CMMS, the maintenance system, and remain maintenance work orders.